**Q: If I only change one thing about how I use Claude Code, what should it be?**

Adopt verification, which means giving Claude a way to check its own work. It is the Claude Code team's number one tip, and it markedly improves the quality of the final result. When Claude can close the feedback loop on its own, it iterates until the output is right.

What verification looks like depends on the domain. It might be bash commands, a test suite, a simulator, or browser testing, but the principle is the same in each case. The team's advice is to invest in domain-specific verification. For frontend work, for instance, the Claude Code Chrome extension gives Claude a browser to check the site in.